A warning about what to set up next, shown on a new OAuth app's page in the Claude Console, is expected when authentication was left for later. During creation of a Linked billing (beta) app, the client authentication dialog and the **API authentication** screen can each be bypassed, and the warning stays until their settings are filled in. The button that defers them is labeled **Skip for now**.